**What does the text after `/claude-api build-eval` do?**

It names what you want to measure. In the claude-api skill, `/claude-api build-eval` starts an interview for building an eval of a Claude-powered application, and the first question asks which use-case or feature you're evaluating. An argument is taken as your answer to that question. For example:

```
/claude-api build-eval the support ticket classifier
```

With that argument you're asked to confirm that the ticket classifier is the target, instead of being asked from scratch. Leave the argument off and the interview opens by asking what you want to evaluate. Name a single feature, since each eval covers one flow.